**Q: Any real numbers on what a subagent saves on the Claude API?**

Yes. The Claude Cookbook cost optimization example, published August 9, 2026, measured this on an insurance claims queue. A subagent is a nested messages loop with its own context, and here one ran the precedents lookup a single time on a Haiku model. It peaked at 117,248 input tokens and passed a one-line extract to the main orchestrator loop.

The orchestrator, which used `cache_control={"type": "ephemeral"}`, went from 13,240 to 17,946 tokens across ten turns and three claims. Subagent and orchestrator together cost $0.3978, which was 78% cheaper than the unmanaged loop. In the same example, client-side pruning saved 29%. The subagent pattern pays off when the subtask's tool results are large relative to the parent's cached prompt.